After moving to a new workstation, a frontend contractor named Jonas sees `Executable not found in $PATH: "<binary>"` on the **Errors** tab of `/plugin` in Claude Code. He has reinstalled his code intelligence plugin twice, and the message keeps coming back.

Reinstalling the plugin doesn't supply the missing piece. The plugin connects to a language server binary that is installed separately, and Claude Code spawns it by command name from `PATH`. The fix has three steps:

1. Install the language server binary.
2. Confirm it's on the `PATH` of the terminal he starts `claude` from. For the TypeScript server, that check is:

   ```shell
   which typescript-language-server
   ```

3. Start a new Claude Code session.

Jonas should run the check in the terminal he launches `claude` from, since that terminal's `PATH` is the one that counts.